A sales-analytics product lets customers upload a CSV, which lands in S3. The Python backend then starts an agent session, and the developer wants that session to remember which upload it is about.

In Claude Managed Agents (beta) with a self-hosted environment, where sandboxes run on your own infrastructure, the Python SDK accepts the reference as `metadata` at creation:

```python
session = client.beta.sessions.create(
    agent=agent.id,
    environment_id=environment.id,
    metadata={"input_file": "s3://my-bucket/data.csv"},
)
```

Here `client` is the SDK client, and `agent` and `environment` are the agent and self-hosted environment she already has. The call stores the path under the key `input_file`. Anthropic doesn't mount the file, so her spawn script (the code that launches each sandbox) later retrieves the session with `GET /v1/sessions/{session_id}`, reads the path, and stages the CSV into the working directory before any tool runs.